Nudging Claude between tool calls, for instance about remaining steps, calls for a message that expires without being removed, since removal edits the history and breaks the prompt cache. On every model and platform that accepts mid-conversation system messages (Claude Sonnet 5 does not), the Claude API offers one in beta:

```json
"messages": [
  ...history,
  {"role": "system", "content": "Three steps remain.", "clear_at": "next_user_message"}
]
```

The request has to enable `mid-conversation-system-clear-at-2026-08-21`. What limits the `role: "system"` reminder to a single turn is its `clear_at` field, set to `"next_user_message"`.